A price-comparison service has an agent that searches the web for retailers and then opens their product pages. Checking a usage report, the developer sees 40 searches but zero page fetches, although the agent clearly read dozens of pages, and suspects a broken counter.

The counter is working as designed. On Claude Managed Agents (beta), the `session.usage` event, a snapshot of a session's cumulative usage, includes request counts under `server_tool_use`. `web_search_requests` is metered and priced per request into list cost, the session's running total at public list rates. At $10 USD per 1,000 searches, 40 searches add 40 cents.

`web_fetch_requests` reads `0` because web fetch requests have no per-request charge and aren't metered. The developer can use the search count to explain part of the session's `list_cost`, but shouldn't treat the fetch field as evidence of how many pages the agent opened.